Web monitoring, which tracks changes over time, is handled in Claude's Parallel Search plugin by a group of four tools, and using it depends on being signed in to Parallel. The tools in that group are named `web_monitor_create`, `web_monitor_list`, `web_monitor_events` and `web_monitor_cancel` on the Parallel Search page of the Claude marketplace.